**Shipping an edited Skill in the research-desk workshop**

After improving `skills/edgartools/SKILL.md`, a participant in Anthropic's research-desk workshop (cwc-workshops on GitHub, Act 4) uploads it as a new version. One requirement applies: the folder in the upload's filename must equal the `name` declared in SKILL.md, which is `edgartools-sec-data`. The command reads the skill id from `desk.json`, sends three headers including the beta header `skills-2025-10-02`, and posts the file as the multipart field `files[]` to the Skills API versions endpoint:

```bash
# The upload folder name must match the `name` in SKILL.md (edgartools-sec-data).
curl -sS -X POST "https://api.anthropic.com/v1/skills/$(jq -r .skill_id desk.json)/versions" \
  -H "x-api-key: $ANTHROPIC_API_KEY" \
  -H "anthropic-version: 2023-06-01" \
  -H "anthropic-beta: skills-2025-10-02" \
  -F "files[]=@skills/edgartools/SKILL.md;filename=edgartools-sec-data/SKILL.md"
```